**I assumed any span I open while iterating over a Claude stream would nest under the SDK's request span. Mine sit beside it. Why?**

The assumption doesn't hold for streams. While your loop body runs, the Claude Python SDK's `anthropic.messages.create` span isn't the current OpenTelemetry span, so spans you start there become its siblings. To group per-chunk work with the request, wrap the call and the loop together in a span of your own, which then parents both:

```python
with tracer.start_as_current_span("stream_haiku"):
    with client.messages.stream(
        model="claude-sonnet-5-5",
        max_tokens=2000,
        messages=[{"role": "user", "content": "Write a haiku about distributed tracing."}],
    ) as stream:
        for text in stream.text_stream:
            print(text, end="", flush=True)
```

SDK tracing is a beta feature, and its span names may change between versions.